**Who should I picture on the other end of a Claude prompt?**

*First week using the Claude API. Should I write to it like a search box, or like a senior teammate who already knows how we work?*

Picture someone else: a brilliant employee who has just been hired. That person is highly capable but lacks context on your norms and workflows. If you ask a new hire to "write the release notes the usual way," they can't know what the usual way is, so you would describe it. Give Claude the same explanation, because the more precisely you explain what you want, the better the result. Anthropic recommends this mental model as a general prompting principle for current Claude models, a group that includes Claude 4.6 and later models and Claude Haiku 4.5.